Hugging Face Skills, a plugin in the Claude plugin marketplace, names three slash commands in its usage instructions, each tied to one task:

```
/hugging-face-model-trainer
/hugging-face-datasets
/hugging-face-evaluation
```

The first, `/hugging-face-model-trainer`, fine-tunes LLMs (large language models) on cloud GPUs. The second, `/hugging-face-datasets`, manages datasets. The third, `/hugging-face-evaluation`, runs benchmarks. The plugin's skills can also be invoked with natural language prompts.